Writing the methods paragraph of a manuscript, a PhD candidate needs to state which model she actually trained. She followed the sysVI (System Variational Inference) workflow in the scvi-tools skill of Anthropic's bio-research plugin, but the class in her notebook is called SCVI, and she wonders whether she made a mistake.

She copied it correctly. The workflow's training step uses the standard SCVI class, with `sample` as the within-system batch and `system`, the technology label, as a categorical covariate:

```python
scvi.model.SCVI.setup_anndata(
    adata,
    layer="counts",
    batch_key="sample",
    categorical_covariate_keys=["system"]
)
```

The workflow notes that true sysVI would use `scvi.model.SysVI.setup_anndata(...)` if it is available in the installed version. It also warns that sysVI may be accessed differently depending on version and says to check the scvi-tools documentation for the current API. What she ran is scVI with system as a covariate.